**Which models support threshold compaction on the Claude API?**

*Need the model list for auto-summarizing context via the Messages API, calling the Claude API directly.*

Threshold compaction, which summarizes older context at a token trigger, is in beta through the Messages API on the Claude API for these models:

- **Fable:** Claude Fable 5.2, 5.1 and 5
- **Mythos:** Claude Mythos 5.2, 5.1, 5 and Claude Mythos Preview
- **Opus:** Claude Opus 5.6, 5.5, 5, 4.8, 4.7 and 4.6
- **Sonnet:** Claude Sonnet 5.6, 5.5, 5 and 4.6
- **Haiku:** Claude Haiku 5.5

Opt in with a `compact_20260112` edit and the `compact-2026-01-12` beta header. Claude Haiku 4.5 is absent from this Messages API list. Other platforms have their own lists, and some are shorter: Amazon Bedrock and Claude Platform on AWS each cover fewer models.